At a software company, the head of HR has been running a harassment inquiry for a week, with the legal team answering questions now and then. She now wants to set up a formal log for it.

She turns to the employment-legal plugin from Anthropic's claude-for-legal repository. Its internal-investigation skill tells Claude to confirm one thing before opening a matter: is this investigation attorney-directed? If it is not, Claude is to flag the question to the attorney before creating any log or file.

Her arrangement matches one of the two cases the skill names, where HR runs the investigation with legal in an advisory role. The other is an investigation that was not initiated at the direction of counsel for the purpose of obtaining legal advice. In either case the privilege analysis changes materially, and the skill's default labeling may be misleading.